**Q: Honestly, I'm stretched thin. How much time does the Claude nonprofit data-and-policy tutorial eat up if we're on Team, and do I need a committee?**

No committee is needed. On the Claude Team plan, Claude Academy's nonprofit data-handling and AI use policy tutorial takes roughly 30 minutes of your own time as the admin, and the work is mostly yours.

Two other parties are involved. You send three questions to staff in the second phase, and you should allow a few days for their answers. At the end, whoever leads the organization signs the policy. Plan for the calendar time to be longer than the hands-on time because of that wait. These estimates are for Team specifically.